**Turns that can break a message thread**

Expiry is not the only way to lose a conversation that the Claude Messages API holds through the beta `thread` field. A reply may go unstored, as when `max_tokens` cuts off a tool call at its end or a fallback model produced it. The next input may also be something the stored conversation can't accept, like an image arriving in a conversation with no earlier images. In these cases, as with an expired thread, the continue request gets a 404 whose `error.details.error_code` is `"thread_not_found"`.